**`client.messages.create` with the memory tool (Python)**

`client.messages.create` in the Anthropic Python SDK accepts the memory tool like any other `tools` entry, so basic usage is an ordinary Messages call. The memory tool lets Claude keep files under `/memories` between conversations.

```python
import anthropic

client = anthropic.Anthropic()

message = client.messages.create(
    model="claude-opus-5-6",
    max_tokens=2048,
    messages=[{"role": "user", "content": "Draft the agenda for our next planning meeting."}],
    tools=[{"type": "memory_20250818", "name": "memory"}],
)
print(message)
```

The call only declares the tool. Your application still runs each memory operation that `claude-opus-5-6` requests.